**Edit notes: a status-page sentence that overstates Priority Tier**

A team that calls the Claude API drafted this line for its customers: "All of our AI requests are guaranteed 99.5 percent uptime through Priority Tier." Priority Tier is the legacy service tier whose requests the API handles ahead of all others. It is open only to organizations with an existing capacity commitment, and such commitments can no longer be bought. The draft has two errors.

*"Guaranteed."* The 99.5 percent figure is an uptime target. Priority Tier works toward it by giving requests prioritized computational resources. The verb should be "targets."

*"All of our AI requests."* The target reaches only as far as the capacity that the team committed to. A commitment is defined by four items: an allowance of input tokens per minute, an allowance of output tokens per minute, a duration, and a single model version. The two per-minute allowances mark the edge of prioritized service. When demand runs past them, the API moves the extra requests to standard tier automatically. Standard tier offers best-effort availability, so those requests are outside the 99.5 percent target.

One more condition belongs in the team's internal notes. Requests assigned to Priority Tier also draw on the organization's regular rate limits, and a request that would exceed those limits is declined.

*Suggested rewrite:* "Requests that fit within our committed Claude capacity run on Priority Tier, which targets 99.5 percent uptime. Requests above that capacity are served at standard tier with best-effort availability."

To see how traffic actually splits, the team can log the `service_tier` field in the `usage` object of each Messages API response.